Anthropic invoices for Claude Pro, Max, and Ultra plans are issued only when the plan was purchased on the web. Subscriptions started inside Claude for iOS or Claude for Android work differently, because Anthropic does not issue invoices for them. The Apple App Store or Google Play bills those subscribers directly, and the receipts for their charges are available in the subscriber's app store account.